After a redeploy kills a Python process mid-session, a Claude Managed Agents client needs to know where each custom tool call stands. The session's events already record that. Deriving every call's state from those events is what lets a client pick up after a restart or rejoin after a dropped stream. This design belongs to the reference custom tool loop, the async Python pattern for custom tools. One consequence remains: a tool that was mid-run when the process died runs a second time.